A photographer who works from a spare bedroom and owns costly cameras thinks her tax estimate looks high, and she wonders whether it counted either of those things. The last section of the quarterly estimated tax summary tells her. The tax-season-organizer skill, part of Anthropic's Small Business plugin, ends that document by bulleting every assumption:

- the bracket rate
- the business structure
- state taxes excluded
- the deductible half of self-employment tax included
- deductions not applied: home office, QBI (qualified business income), and depreciation

Reading the list, she learns that the estimate applied neither a home office deduction nor depreciation, and that it leaves out state tax entirely. The summary is prepared for review by her accountant, so these bullets show which points the two of them still need to check.